A finance analyst at a marketplace company questions why spending on advice for sellers should matter to shoppers or to the platform itself. Anthropic's Grab case study lays out a chain of effects that it calls a virtuous cycle. It begins when merchants implement recommendations from the Merchant AI Assistant, Grab's Claude-powered business advisor. The examples given are adding menu photos, launching targeted promotions, and optimizing listings. Consumers can then find a more vibrant platform with engaging offers and diverse options. Better-performing merchants lead to satisfied customers, and that in turn strengthens the Grab platform. The analyst should note the condition at the start of the chain: as the case study describes it, the effect comes when merchants act on the advice.